# How to test for conversation edits before moving traffic to Claude Fable 5.2

Claude Fable 5.2 applies a prefix check to every Messages API request. The check fails with a 400 error when `system`, `tools`, or earlier messages change mid-conversation and the thinking blocks that followed the change are sent back. A retry with the same body fails again, so these edits are best found before launch.

**1. Decide whether you are affected.** If Claude Code, claude.ai, Claude Managed Agents, or the Claude Agent SDK keeps your conversation history, the check changes nothing for you. Continue if your own code builds `messages`.

**2. Test on today's model.** Anthropic describes a test under "Test your code for prefix check failures." Run it against the model you use now, Claude Fable 5.1 or Claude Opus 5.5, before production traffic switches.

**3. Add a second run for unpinned MCP servers.** If you use the MCP connector and haven't pinned a server's tool list, run the test against `claude-fable-5-2` as well. A tool list that differs between requests is an edit for Claude Fable 5.2 thinking blocks. It isn't one for Claude Fable 5.1 or Claude Opus 5.5 blocks.

**4. Review conversations in progress.** Conversations from Claude Fable 5.1 or Claude Opus 5.5 can continue on Claude Fable 5.2, though those with edited `system`, `tools`, or history can receive the 400 error.

**5. Choose the mismatch behavior.** Leave `thinking.block_binding.prefix_mismatch_behavior` at `"error"`, its default, if a mismatch could only be your bug. The alternative, `"drop_block"`, needs `thinking-binding-controls-2026-08-01` in the `anthropic-beta` header. It proceeds without the affected reasoning and is a stopgap, because output tokens can rise.